Three scores but only two drop counts appear when a team reports an eval of history-editing fixes on Claude models with preserved thinking, such as Claude Mythos 5.2. The baseline arm reuses an existing score, while the before-fix and after-fix arms both run with `drop_block`, the Claude API behavior that drops invalid `thinking` blocks. Token usage accompanies these numbers, and everything is broken out by traffic class in adjacent form. That comparison is the output of the three-arm protocol.